Search terms in request URLs are a kind of Claude Enterprise data that your customer-managed encryption key (CMEK) doesn't encrypt. Some searches send the typed terms in the request URL, so the terms might be recorded in logs outside your key. These searches include search boxes that look up items by name and chat search in older versions of Claude for iOS and Claude for Android.